To stop a code reviewer from withholding bugs that it considers minor or is unsure about, the prompt can ask for everything and assign filtering to a separate verification step. Anthropic recommends this wording for Claude Opus 4.8, a model that might follow restrictive instructions like "be conservative" closely enough to lower measured recall:

```text
Report every issue you find, including ones you are uncertain about or consider low-severity. Do not filter for importance or confidence at this stage - a separate verification step will do that.
```

Both importance and confidence are ruled out as reasons to drop a finding at this stage.